A comment like "consider revising" leaves a lawyer with the drafting still to do. The alternative is a memo that can be acted on in a single pass: every flagged term rated for severity, explained in terms of business impact, paired with a proposed fix written as specific redline language, and marked for escalation where escalation is needed. That is the output format set by vendor-agreement-review, a skill in the Commercial Counsel (commercial-legal) plugin of anthropics/claude-for-legal.